**What's the risk in a .NET solution that has `Anthropic` 13.0.0 and an older `Anthropic.Vertex`?**

I'm auditing dependencies after our move to Claude API version `2026-10-21`. Installation raised no objection to this pairing.

**Answer:** The risk shows up at run time. An earlier `Anthropic.Vertex` installs alongside `Anthropic` 13.0.0, yet it can fail when the code executes. The matching release is `Anthropic.Vertex` 1.0.0, which needs `Anthropic` 13.0.0, and it belongs in the same upgrade.

While auditing, look for the other C# companion packages that behave this way: `Anthropic.Bedrock`, `Anthropic.Foundry`, `Anthropic.Aws`, `Anthropic.GoogleCloud` and `Anthropic.Mcp`. Each one you use goes to 1.0.0. If a project calls a Claude model numbered 4.6 or lower on Amazon Bedrock, keep it on its existing SDK version instead.